Setup is complete, and an HR generalist at a nonprofit is looking at Anthropic's employment-legal plugin (claude-for-legal repository) with no idea where to begin. The cold-start-interview skill anticipates this. Once it has written the practice profile, Claude asks "Want to see what I can help with?" and, on a yes, shows a specific list of what the plugin does best, such as reviewing offer letters, terminations and worker classification, instead of a generic template.

It also recommends a first step: run `/termination-review` on a hypothetical termination, because that is the skill most likely to surface how the risk calibration reads. The user can instead say what is on their plate and let Claude pick.

The offer addresses two problems at once: not knowing what to do first and not knowing what the plugin can do. It is skipped if the user already named a concrete first task during the interview.